A hardware startup wants a handover export for one Claude Enterprise project. Its script downloads every cloud session in the organization and discards those that belong elsewhere.

The Compliance API can filter on the server. Pass 1–10 `project_ids[]` values to the remote session list, and it returns only those projects' sessions:

```bash
curl --fail-with-body -sS -G \
  "https://api.anthropic.com/v1/compliance/apps/sessions/remote" \
  -H "x-api-key: $ANTHROPIC_COMPLIANCE_ACCESS_KEY" \
  -H "anthropic-version: 2026-10-21" \
  --data-urlencode "organization_ids[]=91012d09-e48b-438e-a489-1bebfd8fa6f9" \
  --data-urlencode "project_ids[]=chan_01Hq7ZkXw3Tn5vB8mRc2LdPy"
```

The filter takes only IDs of projects in the new projects experience, where `is_coordinated` is `true`. The List projects endpoint supplies those IDs, so the script looks the project up there first and checks that field. The request must cover exactly one organization, which is why the example passes the project's `organization_uuid` as the only `organization_ids[]` value. The Compliance Access Key needs the `read:compliance_user_data` scope.